**`status.healthy` in two timing gaps**

`status.healthy`, the Claude Admin API field that shows whether a customer-owned storage bucket passed the latest check with a result, behaves differently in two cases where events from organization webhooks (beta) can be missed:

| Case | Might be missed | `status.healthy` |
| --- | --- | --- |
| Writes fail and work again between two daily checks | `external_storage.failed` and `external_storage.recovered` | Unchanged |
| The bucket failed before these events were added to an endpoint | `external_storage.failed` | `false` |